A university's desktop support lead has Claude models enabled in a Google Cloud project and a spare test laptop. She was about to write a configuration profile by hand, key by key, to point the Claude app at that project.

Claude Desktop on 3P has an in-app configuration window for this, and it supports Google Cloud's Agent Platform under its former name, Vertex AI. On the evaluation device she does the following:

1. Open **Developer > Configure Third-Party Inference…**.
2. In the **Connection** section, set **Inference provider** to **Vertex AI**.
3. Fill in the connection fields in the **Vertex AI credentials** card.
4. Under **Models**, add at least one **Model list** entry using the publisher model ID, for example `claude-sonnet-5`.

Clicking **Export** afterwards produces a file that she deploys with MDM, her device management tool.